Subtotal: For Brands, a Claude marketplace plugin for working with purchase data that consumers share through Subtotal, labels its tools by their effect on the account. A tool that changes the account is marked as a write action. A tool that removes or overwrites something is marked as destructive. The plugin's data queries, by contrast, are read-only.